Asset Balances V2 (API type `RAW_BALANCES_V2`) is a TRES Finance report that lists current balances in a cleaner layout meant for sharing. According to the tres-report-advisor skill in the TRES Finance plugin for Claude Code, this report does not support Time Capsule, the feature that reconstructs balances at a past date. Historical lookups therefore need one of two other reports: Asset Balances with Time Capsule, which is reconstructed, or Asset Balances - Archives, which is based on commit snapshots.